A message that ends with `managed by your organization and must be completed in the terminal.` can appear on the sign-in screen of the Claude Code VS Code extension when you set out to sign in to your organization's Claude apps gateway. The first fix is to update the VS Code extension. If the message is still there afterward, or if you'd rather not update, install the Claude Code CLI, click **Run `claude` in terminal**, and run this command there:

```
/login
```